**My role in our Claude Console organization is just "user." I assumed that means I can never make an API key. True?**

Not necessarily, because a workspace role can give you that ability. Pick a workspace where you're a Workspace Developer, Workspace Limited Developer, or Workspace Admin, then do this:

1. Go to the API keys page (`platform.claude.com/keys/api-keys`) and click **Create key**.
2. If the dialog starts by offering other ways to connect, click **Somewhere else**.
3. Set **Scope** to the workspace where you hold one of those roles.

Should **Create key** be absent or disabled, or the Console tell you that you lack permission, ask an organization admin for help.